Project linking on Claude Models on Google Cloud (Google managed) connects a Google Cloud project to the organization that creates your user profiles, the records whose IDs attribute requests to end customers. It comes first, and it applies to every project that sends user profile IDs. Once the links are made, tell your Anthropic account team which projects they cover. One caution applies if you offer zero data retention (ZDR): check how to keep ZDR off a Google Cloud project before linking a project for end customers who aren't eligible.